**Q: How can I break artifact creation down by person, group or product in the Claude platform's organization Analytics API?**

Set the `group_by[]` parameter. The dimensions allowed for artifact activity are the three values of `AnalyticsArtifactGroupBy`:

```
AnalyticsArtifactGroupBy = "product" or "rbac_group_id" or "user_id"
```

A breakdown by product, for example, uses:

```
group_by[]=product
```

Without grouping, each `AnalyticsArtifactActivity` row covers one (`artifact_type`, `is_shared`) bucket on a given day. With `group_by[]` set to `product`, `user_id` or `rbac_group_id`, each row is further split by the flat group keys, and the counts are scoped to that cut. Grouped by `user_id`, a row's counts describe that one user's artifacts in the bucket, not the whole bucket.